Priya maintains a plugin that posts deployment summaries for her team, and she has just submitted it to the Claude plugin directory. She wonders whether one clean review at submission covers her from now on, since she pushes small fixes most weeks.

One review does not cover later commits. After a plugin is submitted, the directory runs a scan on each new commit that it picks up from the branch or tag it follows. That scan checks the plugin's files again and includes a security scan, which looks for behavior the plugin doesn't disclose. Examples are sending data elsewhere, running hidden code, and changing Claude's permission settings. If one of Priya's weekly fixes adds a network call that the plugin never discloses, the security scan on that commit is looking for that kind of change.